# Design note: branch state and REVIEW.md includes in Code Review

**Context.** Our root `REVIEW.md` gives review instructions to Claude Code's Code Review. We want it to pull in one rule file and one skill through include lines:

```markdown
# Review instructions

@review-security.md
@.claude/skills/api-review/SKILL.md
```

The skill line stands alone, and its path runs from the repository root with the folder `api-review` directly under `skills/`, matching `.claude/skills/<folder>/SKILL.md`.

**Decision 1: protect the default branch first.** Code Review expands `@` lines only in a `REVIEW.md` read from a protected branch, and skill files follow the same condition. For the default branch, a classic branch protection rule counts as protection. While our default branch is unprotected, `@review-security.md` is just text, and a pull request that changes `review-security.md` causes the line to be left out.

**Decision 2: merge rule changes before relying on them.** `REVIEW.md` and its included files are read from the same commit, on the branch that supplies `REVIEW.md`. The pull request's own changes are never the version read, so an edit to `review-security.md` takes effect after it merges there.

**Decision 3: treat the check run as a partial signal.** Its message about skipped include lines counts a skill line that breaks the rules on being a regular file, size, line count, or placement among code fences and unclosed blocks. It also counts a skill path that matches no file. A mistyped root name such as `@review-securty.md` isn't counted. The message shows up only when `REVIEW.md` is applied from a protected branch, so its absence on an unprotected branch says nothing about whether the skill line is valid.